**Briefing: three signals that can mislead the `crm-autopilot` skill**

The gotchas reference for `crm-autopilot`, part of Anthropic's small-business plugin, identifies several pieces of information that look conclusive during HubSpot work and are not.

**`onboarded: false`.** The `get_user_details` result carries an `onboarded` flag, which might be mistaken for a sign that the portal, the owner's HubSpot CRM, is empty. It records only whether HubSpot's guided setup ran. A portal packed with contacts can return `onboarded: false`, so the skill warns Claude against using the flag as the emptiness test and directs it to the record counts.

**"No match" on an email search.** The reference states that HubSpot's deduplication relies on an exact email match and treats differently cased versions of one address as distinct. A search for `Sarah.Lin@acme.com` may return nothing while `sarah.lin@acme.com` already exists. Creating a contact on that result leaves a silent duplicate, which the reference says destroys the owner's trust in the skill.

**The most recent email.** During CRM cleanup, a new message may point to a next step other than the one stored in `hs_next_step`, the field that records it. If the owner set that value, it may reflect a phone call, a Slack thread or a private note that is invisible to the skill. In the reference's example the field reads "wait for legal review," set by the owner 3 days earlier, and an Apr 19 email suggests that a pricing review is also needed. Claude is told not to overwrite it. It should display the present value, propose the change explicitly as an append or a replacement, and wait until the owner approves.